**`user.custom_tool_result`, `user.message` and `user.interrupt` as stop controls**

These three events end work early in a Claude Managed Agents session with async tools (beta), and they differ in scope:

| Event | What it ends |
|---|---|
| `user.custom_tool_result` with `is_error` set to `true` | One custom tool call |
| `user.message` asking the agent to end a script | One script of the primary thread, though the agent might not do it |
| `user.interrupt` | Every open script of the threads it reaches, closing their open calls |